**Q: I just started with Claude Code and noticed a folder called `.claude` in my repo and another one in my home directory. Why two?**

`.claude` is the directory where Claude Code configuration lives: instructions, settings, skills, subagents and similar items. The two copies differ in reach. The `.claude/` folder inside your repository holds that project's settings, rules, skills, subagents and other configuration. The one in your home directory, `~/.claude/`, is its global counterpart, and the configuration files there apply to you in every project on that machine. Put something in the project's `.claude/` when it belongs to that codebase, and in `~/.claude/` when you want it to follow you across all the projects you open on this computer.